**Is there an example anywhere of a command that sets up a plugin's config file for the user?**

Yes. Anthropic's claude-plugins-official GitHub repository contains the plugin-dev toolkit for building Claude Code plugins, and its plugin-settings skill ships an example slash command in the file create-settings-command.md, titled "Create Plugin Settings". The command collects a user's preferences and turns them into a settings file at `.claude/my-plugin.local.md`. In that path, `my-plugin` is a placeholder name used by the example, following the `.claude/plugin-name.local.md` pattern that the plugin-settings skill covers. The file lives at `plugins/plugin-dev/skills/plugin-settings/examples/create-settings-command.md` in the repository.